"Claude for Nonprofits: A Staff Guide to Making Claude Useful on Day One" is an Anthropic webinar aimed at people who work at nonprofits. It runs 45 minutes, is available on demand, and is built to be useful the same day. Both the Team and Enterprise plans are covered, and each is labeled. The featured speaker is Maria Wang-Faulkner, Partner Success Manager, Beneficial Deployments at Anthropic.